**Knowing when a backgrounded tau2-bench run is done**

Process exit is the signal to wait for when a tau2-bench run is in the background, according to `TAU_BENCH_SETUP.md` in Anthropic's "Picking the Right Model" workshop. A loop such as the following blocks until then, after which the captured output and `results.json` can be read:

```bash
until ! pgrep -f "tau2 run" > /dev/null; do sleep 3; done
```

Tailing gives no progress information. The results file starts out containing `"simulations": []` and is filled only at the end, while stdout is buffered by `tau2`.